# Troubleshooting: An MCP Client Misses "Resource Not Found" on Some Servers

**Symptom.** A Model Context Protocol (MCP) client recognizes a missing resource when talking to one server, yet treats the same condition from another server as an unrelated failure.

**Likely cause.** The servers may be built on MCP SDKs that report the condition with different JSON-RPC error codes. MCP proposal SEP-2164, created on 2026-01-28, surveyed the SDKs and found four codes among the 8 that had built-in resource handling:

| Code at the time of the survey | Name | MCP SDKs |
| - | - | - |
| `-32002` | custom RESOURCE_NOT_FOUND | C#, Rust, Java, Go, PHP |
| `-32602` | InvalidParams | TypeScript |
| `-32603` | INTERNAL_ERROR | Kotlin |
| `0` | generic | Python |

Two more SDKs defined no code at all. Ruby left the matter to the server implementor, and Swift had no built-in handler.

This spread was the problem that SEP-2164 set out to fix. Clients could not detect a missing resource reliably across implementations, and one that needed to separate it from other errors had to cover all of the variants.

**Resolution.** SEP-2164, which is Final, says that an MCP server MUST return `-32602` (Invalid Params) when the requested resource does not exist. Its migration path adds that, during the transition, clients SHOULD handle both `-32602` and `-32002` as resource-not-found.

**Caution.** The table describes the SDKs as the proposal surveyed them. SEP-2164 is a historical record, and the current MCP specification and its changelog are the authority on present requirements.